A single memory created through the Anthropic Terraform provider can hold at most 100 kB of UTF-8 text, which is 102,400 bytes. At the other end of the range, a memory with no text at all is allowed, and you make one by supplying `""`. Both rules apply to the required `content` argument on the `anthropic_beta_bedrock_memory` resource, which represents a text document in a memory store.